**Q: Claude Code's Grep and Glob tools got faster on Windows. What changed, does it apply on Foundry, and can I opt out?**

Claude Code 2.1.352 (December 17, 2026) improved Grep and Glob speed on Windows by reusing one search process. The improvement included Bedrock, Vertex and Foundry, so a Foundry setup on Windows gets it too.

Opting out takes two things together. Set this variable:

```
USE_BUILTIN_RIPGREP=0
```

Also make sure that `rg`, the ripgrep command, is on your `PATH`. The opt-out was given as `USE_BUILTIN_RIPGREP=0` with `rg` on `PATH`, so check that `rg` is there before you set the variable.